**Prompt edits as a cost lever on tau2-bench retail**

Prompt edits changed agent behavior in Anthropic's first tau2-bench retail search with the Claude API skill's `hillclimb` command (September 6, 2026), but none gave a durable gain. On that workload, cost per task depended on the number of turns and the cached prefix that each turn re-reads, not on wording. One edit, telling Claude Sonnet 5 at `low` effort to transfer to a human only when asked, fixed its 3 target cases and broke 10 others with a generic "say what you can and can't do" template. It scored 71.9% and was reverted.